One edit can alter Claude's guidance in many Slack channels. If Support tools is attached to three channels and an admin rewrites its wording with only the first in mind, new sessions in the other two receive the rewrite as well, while sessions begun before the update don't get it. The cause is that Support tools is a Bundle, a named set of access in Claude Tag, and Bundle instructions are shared by every attachment. The Claude Tag API is a beta restricted to Claude Enterprise organizations.